Kofi's team starts every Claude Code prompt with a ticket number, and afterward each person renames the session by hand so that it can be found later. People forget, and the session list fills with titles that nobody can match to a ticket.

A hook can do the naming. Claude Code 2.1.94, released April 7, 2026, added `hookSpecificOutput.sessionTitle` to `UserPromptSubmit` hooks for setting the session title. Kofi writes a `UserPromptSubmit` hook that works out the title he wants, such as the ticket number plus a few words, and returns it in the `sessionTitle` field inside `hookSpecificOutput`. The field was added for the `UserPromptSubmit` hook event specifically, so that is the event his hook has to be registered under. Teammates need version 2.1.94 or later.